**Coinbase plugin for Claude: how does it authenticate, and which skill does it?**

The `coinbase-mcp` skill does it, using native OAuth. In the Coinbase plugin listed in the Claude marketplace, that skill connects the hosted Coinbase MCP through native OAuth and verifies access. It also uses the tools exposed by the selected client for market data, portfolios, orders, and other supported workflows, so the tools it works with are the ones that client exposes. Although orders are among those workflows, the plugin as a whole is listed as read-only Coinbase MCP access to market data, authorized balances and holdings, and order history.